# Design note: the `safeguards` field in Claude Desktop gateway traffic

**Context.** On an LLM gateway deployment of Claude Desktop, the model provider reviews Claude's actions in Auto mode and returns a verdict, its decision, for each one. There is no dedicated review call: the session's normal request asks for the review, the response brings the verdicts, and an action with a verdict triggers no further request. To let the provider judge each action, the request describes the session in a field named `safeguards`.

**Position and shape.** `safeguards` is a top-level field of the request body. What it holds can differ from one Claude Desktop version to another, so the gateway shouldn't enforce a closed list of keys. Unknown keys, wherever they occur in the field, are accepted and forwarded.

**Contents.** The field includes details such as these:

* Auto mode rules, among them any that the organization added and, in Code sessions, any that the user added
* Permission rules and folder paths, the user's home folder included
* A user name, for example the login name on the device or the text before the `@` in the user's Git email address
* Git state, such as the branch, the remotes, and how many files have changed

**Logging.** Because the field is part of the body, a gateway that logs request bodies records these details as well.

**When sessions ask for the review.** They ask while **Server-side Auto mode checks** (`inferenceGatewayAutoModeServerChecks`) is on, and leaving the key unset means on. After Claude Code's built-in safety check ends for all organizations on February 16, 2027, Claude Desktop 19.9903.1 or later asks the provider regardless of whether the setting is off.